**`workflow_run` events after a successful delete or archive**

A `workflow_run` event reporting the end of a session's runs does not follow a successful delete in Claude Managed Agents (beta), so an application should not wait for one. Archiving has its own effect on open runs: when the archive succeeds while a workflow run is open, it ends that run. Success isn't assured for either operation, because both might return a 400 error while a run is open.